**Valid key equals accepted request, or so I believed.** I've used the Claude API for a long time. Now code running in a cloud sandbox with `limited` networking gets refused on certain calls. What product rule is this, and is it generally available?

**Answer:** These restrictions belong to Claude Managed Agents, which is in beta and uses the beta header `managed-agents-2026-04-01`. They apply to calls that code in a `limited` cloud sandbox makes to the Claude API, and a valid key doesn't exempt a call: it can still get a 400 or 403. Examples include redeeming a fallback credit, creating or updating a vault, and changing memories. File uploads and downloads can return a 404 when another organization owns the key. The usual fix is moving the call out of the sandbox, not switching to `unrestricted` networking.